# Side-by-side study: one Claude request in TypeScript, C# and Java

Through Claude Platform, code can use the very Claude models found in claude.ai and Claude Code, by way of the Messages API or Claude Managed Agents. This comparison sends one Messages API request to Claude Opus 5.6 from three Anthropic SDKs.

| | TypeScript | C# | Java |
| --- | --- | --- | --- |
| Install | `npm install @anthropic-ai/sdk` | `dotnet add package Anthropic` | `implementation("com.anthropic:anthropic-java:3.27.0")` |
| Client | `new Anthropic()` | `new AnthropicClient()` | `AnthropicOkHttpClient.fromEnv()` |
| Model | `"claude-opus-5-6"` | `Model.ClaudeOpus5_6` | `Model.CLAUDE_OPUS_5_6` |
| Token setting | `max_tokens` | `MaxTokens` | `.maxTokens(1024)` |

TypeScript describes the request as a plain object in which each message states its role. The answer arrives in `message.content`.

```typescript
import Anthropic from "@anthropic-ai/sdk";

const client = new Anthropic();
const message = await client.messages.create({
  model: "claude-opus-5-6",
  max_tokens: 1024,
  messages: [{ role: "user", content: "Hello, Claude" }]
});
```

C# fills in an object initializer, and the user turn is a `UserMessageParam` with a `Content` property. Two `using` lines are part of the setup.

```csharp
using Anthropic;
using Anthropic.Models.Messages;

var client = new AnthropicClient();
var message = await client.Messages.Create(new()
{
    Model = Model.ClaudeOpus5_6,
    MaxTokens = 1024,
    Messages = [new UserMessageParam { Content = "Hello, Claude" }]
});
```

Java chains calls on `MessageCreateParams.builder()`, adds the user turn with `addUserMessage`, and closes with `build()`. The reply is read through the method `message.content()`.

```java
var client = AnthropicOkHttpClient.fromEnv();
var message = client.messages().create(MessageCreateParams.builder()
    .model(Model.CLAUDE_OPUS_5_6)
    .maxTokens(1024)
    .addUserMessage("Hello, Claude")
    .build());
```